PayPal had more than 12,000 Claude Enterprise monthly active users, according to its customer case study on claude.com. The figure is listed among the study's headline results as "12,000+." The same study describes where those employees used Claude: across the product, technology, and sales parts of the company.